An archaeology department runs an agent that catalogs pottery shards by looking up records, comparing descriptions, and writing entries across many steps. On Claude Opus 4.6, a graduate student added the sentence "You have limited room, so pace yourself" to the prompt, which gives the model no actual number to plan against.

On Claude Opus 5.6, a task budget fits this need. A task budget is a beta feature that tells the model how many tokens it has for a full agentic loop, here the whole cataloging run. Requests that use one need this beta header:

```text
task-budgets-2026-03-13
```

Trying task budgets is a recommended change for applications that move to Claude Opus 5.6 from Claude Opus 4.1, 4.5, 4.6, 4.7, or 4.8, which includes the department's agent.